**Script requirements in claude-tag-plugins**

Scripts in anthropics/claude-tag-plugins are the executable helpers kept in a plugin's `scripts/` folder. CONTRIBUTING.md sets three requirements for them. They must be written in POSIX `sh` or `bash` and depend on nothing beyond `curl` and `jq`. They must be executable, which is set with `chmod +x`. They must exit `0` on success and `1` on any request or API error, writing the error message to stderr.